**Replacing forced status messages**

Forced status messages are on the list of things to change for three starting models: Claude Opus 4.6, Claude Opus 4.5 and Claude Opus 4.1. When Messages API code written for one of them is migrated to Claude Opus 5.6, progress updates take their place. The Claude Opus 5.6 migration checklist does not list this swap for Claude Opus 4.7 or later Opus models, or for the Sonnet models.